**Who actually made AI Fluency for students? Was it written entirely in-house at Anthropic?**

It wasn't Anthropic alone. The Claude Academy course AI Fluency for students came out of a long partnership between Anthropic and two professors: Rick Dakan of Ringling College of Art and Design and Joseph Feller of University College Cork. The course is based on The AI Fluency Framework by Dakan and Feller. It applies the 4D Framework (Delegation, Description, Discernment, and Diligence) to student life, covering both learning and career planning.